**Capping one Claude Enterprise member's monthly spend from the command line**

Suppose an admin wants user `user_01AbCdEfGh` limited to 75000 minor units of usage credits each month. The job needs the member's `user_...` ID, the amount as a string, and an Admin API key scoped for `write:spend_limits`. In an Enterprise organization with usage credits enabled, those pieces go to the set-limit endpoint of the public beta Claude Enterprise Admin API, `POST /v1/organizations/spend_limits`:

```bash
curl -X POST "https://api.anthropic.com/v1/organizations/spend_limits" \
-H "x-api-key: $ANTHROPIC_ADMIN_KEY" \
-H "content-type: application/json" \
-d '{"scope": {"type": "user", "user_id": "user_01AbCdEfGh"}, "amount": "75000"}'
```